Version 1.0 of the documentation for `build-zoom-team-chat-app`, the Team Chat skill in the partner-built Zoom plugin for Claude, is dated 2026-02-09 and was the initial release. Its version history entry lists four areas of content: core concepts (API selection, environment setup and webhooks), a complete chatbot setup example, a message cards reference, and troubleshooting for common issues. The skill is kept in Anthropic's `knowledge-work-plugins` repository.